Two strings that look almost the same can stop a programmatic-access Helm install of Claude Platform MCP tunnels (research preview) from authenticating. If the federation rule was saved with the Claude Console's suggested `https://api.anthropic.com`, it no longer matches the chart's schemeless default, and the comparison is byte-for-byte. You may edit the rule so its audience reads `api.anthropic.com`, or leave the rule alone and set `api.wif.audience`:

```yaml
api:
  wif:
    audience: "https://api.anthropic.com"
```